Over a year, a platform engineer kept appending to the file that teaches Claude Code his team's database migration procedure. It has reached 900 lines, most of them tables of column types and old edge cases. He wants to know how long such a file ought to be.

That file is the `SKILL.md` of a Claude Code skill, a set of instructions that Claude loads when the skill is invoked. The recommended size is under 500 lines, with detailed reference material moved into separate files in the skill's directory. He can leave the procedure in `SKILL.md`, move the tables into `reference.md`, and link to that file from `SKILL.md` so that Claude knows when to load it. The tables then enter context only when needed, instead of every time the skill runs.